Your server needs a credential before it can act as your app for signing in with Claude, which is a beta feature. You can have an identity provider issue the server a signed JWT with a short life, which shows `auth.claude.com` that the request is your app's. That token is a client assertion, and the method is named `private_key_jwt`. Alternatively, generate a client secret in the Claude Console. Confidential clients configure either choice on the **Client authentication** tab of the app.